**Choosing a breakout by scenario**

Each scenario in Part 2 of the Agent SDK Workshop (Python Claude Agent SDK) maps to one of six agent-assembly exercises called breakouts. Investigating an incident across deploys, metrics and runbooks is `sre-agent`. Triaging tickets with KB-grounded responses is `customer-support`. Reviewing an account before renewal for hidden churn risks is `account-intelligence`. Preparing board meetings, drafting email and briefing executives belong to `chief-of-staff`. Rebuilding the guided demo's briefing task in breakout style is `00-warmup`. A participant who brings a use case of their own starts from the blank canvas of `freeform`.